`onUserVideoStatusChanged` and `onSpotlightVideoChanged` are the video callbacks of `IZoomVideoSDKDelegate`, the C++ event interface of the Zoom Video SDK for Windows. Each takes an `IZoomVideoSDKVideoHelper*` and a user list. Their audio counterparts, `onUserAudioStatusChanged` and `onUserActiveAudioChanged`, take an `IZoomVideoSDKAudioHelper*` and a user list instead. The Windows API reference in the partner-built Zoom plugin of Anthropic's knowledge-work-plugins repository declares them as follows.

```cpp
virtual void onUserVideoStatusChanged(IZoomVideoSDKVideoHelper* pVideoHelper,
                                     IVideoSDKVector<IZoomVideoSDKUser*>* userList) = 0;
virtual void onSpotlightVideoChanged(IZoomVideoSDKVideoHelper* pVideoHelper,
                                    IVideoSDKVector<IZoomVideoSDKUser*>* userList) = 0;
virtual void onUserAudioStatusChanged(IZoomVideoSDKAudioHelper* pAudioHelper,
                                     IVideoSDKVector<IZoomVideoSDKUser*>* userList) = 0;
virtual void onUserActiveAudioChanged(IZoomVideoSDKAudioHelper* pAudioHelper,
                                     IVideoSDKVector<IZoomVideoSDKUser*>* list) = 0;
```